**Case study: a shared laptop and two accounts**

A recipe-planning product supports sign-up from its Claude connector through signing in with Claude, a beta service. Its authorization server has chosen to treat logged-in visitors as logged out when Claude's authorization request arrives with `idp_hint=claude`, the parameter that asks it to sign the person in with Claude.

Dana's laptop is still logged in to the product as Dana. Her roommate Luis borrows it, adds the connector in Claude, and signs in with his own Claude account. The ID token carries Luis's `sub`, the value that the server uses first to look up an account.

*Two identities.* The browser held Dana's session, and Luis signed in as someone else. The server decides which account to use; whichever it picks, it logs the person in to that account and names it on the permission screen, where access for Claude is allowed. One move is ruled out: writing Luis's `sub` onto Dana's account, the one that the browser was already logged in to.

*An old account turns up.* No account has Luis's `sub`, but his email address matches one that he created earlier, and it needs a login before linking. The server keeps Claude's request and asks for a new login. Should Luis log in to that matching account, the server links it and proceeds to the permission screen. Should someone type Dana's credentials instead, no link is made.

*Second thoughts.* Luis reaches the permission screen and declines. The server redirects directly to the `redirect_uri` from Claude's request with `error=access_denied` and Claude's `state`. No login page comes in between; that intermediate page belongs to a different case, in which the sign-in request to `auth.claude.com` returns `access_denied`.